**Recording where and when data came from**

An earnings preview produced with S&P Global's `earnings-preview-single` skill rests on intermediate files, which are plain files that Claude writes to `/tmp/earnings-preview/` as tool calls return. The skill, kept in the anthropics/financial-services repository, designs these files so that figures keep their origin and, where relevant, their date.

Dating begins in Phase 1. Claude immediately writes `company-info.txt`, in which the market cap appears with its as-of date and the next earnings quarter is stored as Q# FY####, exactly as the API returned it. The file also holds the ticker, company name, industry, next earnings date and a business description of 2-3 sentences.

During Phase 3, the competitor analysis, raw results are appended after each tool call to one of four CSV files: `prices.csv`, `peer-eps.csv`, `peer-market-caps.csv` and `consensus-eps.csv`. Their header lines, in that order, are:

```
ticker,date,close,source
ticker,period,diluted_eps,source
ticker,market_cap,retrieval_date,source
ticker,period,consensus_mean_eps,num_estimates,source
```

The final column in each file names the exact MCP function call that produced the row. A single price request yields many rows with an identical entry there, and the skill has Claude repeat it on every row so that it is always available. The subject company's prices come first in `prices.csv`, followed by each competitor's as they are fetched.

Market cap rows add a retrieval date, as in this sample:

```
DUK,98300000000,2026-02-19,get_capitalization_from_identifiers(identifier='DUK',capitalization='market_cap')
```

Under the Market Cap Date-Stamp rule, the report uses that `retrieval_date` when it gives a market cap. Should the date differ from the report date, the appendix says so.